**Q: Why go to the trouble of a separate context message? Putting the cart and the page into the system prompt seems so much simpler.**

The `commerce-prompt-caching` skill in the anthropics/commerce-agents repository gives two costs. Per-request bytes placed in the static system block or the tool list would break the system or tool cache span on every request. They would also invalidate the thinking blocks the model signed over the conversation.

Sent as a message, the same bytes keep the conversation append-only: new material is added at the end and nothing earlier changes. Every turn then reads the whole prior conversation from cache, including the context messages from earlier turns. That describes the main design; on a model before 5.5 the reference agents use a second system block instead.